**Iterating on an Approvals classifier and what it uses up**

A wrong answer from a custom Claude Approvals classifier is fixed by changing the classifier's files in the working tree, followed by another eval run to see whether the answer now matches what you expected. These repeated runs aren't free of usage: like evals of `/code-review`, each classifier eval counts toward it. In Claude Code v2.1.346 or later, the public beta command for this loop is `/eval-builder classifier` followed by the name of the classifier.